**Decision guide: keep or disable operator-only authentication**

An app that uses Linked billing (Claude Platform OAuth, beta) starts with operator-only authentication. Under this default, your operator service account bills a linked customer with no customer token at all. The request names the customer's user profile and sets `bill_to: "user_profile"` in `billing_policy`. Billing this way continues after the customer's own access token has expired.

**What disabling it gains.** Afterward, the customer's own access token is the only thing that can bill them. A bug that puts the wrong user profile on a request can no longer charge the wrong customer. The option makes sense once every customer's requests already use their own token.

**What disabling it costs.** All customer traffic then rests on token refreshes. A lost refresh token leaves you unable to bill that customer until they link again. Whatever halts refreshes altogether, such as switching off **Offline access** or clearing the default workspace, causes requests to fail for every customer as each access token expires.

**What to verify before choosing.** The Claude Console tests only three things: that the app has `billing:attribution`, `offline_access`, and a default workspace. Two checks remain yours. Your store must hold a refresh token for each linked customer, and requests made with their access tokens must work.

Keep the default while any customer is still billed through the service account alone. If you disable it and change your mind, turning the setting **Disable operator-only tokenless authentication** off again restores the default.